**My company has Claude on a Team plan and I can't get it to search the web. Is this something I fix myself, or do I need to ask someone?**

Start by asking an Owner or Primary Owner. On Team and Enterprise plan accounts, someone in one of those roles must first enable web search for the entire workspace in **Organization settings > Capabilities**.

After that, any member of the organization can switch it on while starting a chat: click the "+" button in the lower left corner of the chat window and select "Web search." Members can also toggle it off for chats that don't need it. If you have the new Claude experience, no toggle exists, and Claude searches the web when it helps.